**Exact list of what the Claude API compares when redeeming a fallback credit token?**

*Writing a validator. I need field names, and whether the comparison is byte-level.*

Ten fields on the retry must equal those on the refused request:

- `system`, `messages`, `tools`, `tool_choice`
- `thinking`, `cache_control`, `output_config`
- `mcp_servers`, `context_management`, `container`

The comparison isn't byte-level. The API parses both requests first, so your validator should ignore JSON key order and whitespace between JSON elements.

Leave room for limited exceptions in this beta feature, which concern `thinking`, `output_config.effort` and `output_config.task_budget`. For instance, a token from a `server-side-fallback-2026-07-01` request lets the retry omit one of those three when the fallback model rejects its value. The token itself comes from `stop_details.fallback_credit_token` on the refusal.